**Patent Mode and Civil Mode in `/claim-chart`: A Comparison**

The `/claim-chart` skill in the litigation-legal plugin (Anthropic's anthropics/claude-for-legal repository on GitHub) runs in one of two modes, chosen by flag. Its arguments are:

```
[--patent | --civil] [--infringement | --invalidity | --review] [--claim <n>] [--count <name>] [--target <slug>]
```

When neither `--patent` nor `--civil` is supplied, the skill tells Claude to ask the user which mode is wanted.

| | `--patent` | `--civil` |
|---|---|---|
| Product | Patent claim chart | Civil element chart |
| Required input | A patent number and at least one asserted claim | The cause of action (or defense) and the side |
| Sub-modes | `--infringement`, `--invalidity`, `--review` | None listed |
| Where elements start | The asserted claims, parsed into elements | `references/element-templates.md` in the skill directory |
| Step before mapping | Flag disputed terms for construction and apply any Markman order | Confirm the controlling pattern instruction or statute with the user |
| Priority output | Needs-evidence list | Gap list |

A Markman order is a court's ruling on what patent claim terms mean. Patent mode therefore starts from the claim language and any such order. Civil mode starts from a baseline element list, and Claude is told to have the user confirm the controlling pattern instruction or statute before any mapping begins.

The modes share the mapping step. Elements are set against a target, which may be an accused product, prior art, an evidence corpus, or a chart that is itself under review. In either mode the list of what remains unsupported ranks as the most important output.